**Does the Claude batch discount only cover the prompt side? My job is heavy on output tokens, rewriting thousands of old catalog descriptions, so I doubt it saves me much.**

It covers everything. The Message Batches API on Claude Platform bills all token usage at 50% of standard prices, so a job dominated by generated text gets the same halving as one dominated by input. What you give up is immediacy: a batch is a group of Messages API requests that gets processed asynchronously, so you submit it, wait, and collect the replies later. Rewriting a catalog is a good match, since no user is waiting on any single description. If a piece of work does need an answer on the spot, it doesn't belong in a batch.